Under 5000 tokens is the recommended size for what an agent reads at the moment it activates a skill. On activation, the whole Markdown body of `SKILL.md` is loaded, after the `name` and `description` fields were already read at startup. The 5000-token figure is a recommendation. Agent Skills calls this step the instructions level, the second of the three levels of progressive disclosure, between metadata and resources.